The seed doc prompt is an optional step in `/matter-update`, the skill that records new events on a matter in Anthropic's litigation-legal plugin. It comes into play when the update references a document, such as an order, a filing or correspondence. The skill then tells Claude to ask the user whether there is a path to link for that document, and it specifies the tone in two words: "Not pushy."